# Troubleshooting resource limits on self-hosted Claude Code runners

These entries concern Claude Code cloud sessions on self-hosted runners, part of the self-hosted environments public beta for Team and Enterprise plans. Memory, CPU and process limits each fail in their own way, so the symptom points to the limit to check.

**A session ends partway through a task.** Check the memory limit. When a container reaches it, the kernel kills processes inside that container. The suggested starting value for one session is 4 GiB as both request and limit, which satisfies the 4 GB minimum in Claude Code's system requirements. If you raise it, keep request and limit equal so the scheduler accounts for the container's full memory.

**Several sessions end together.** Check the runner's `--capacity`, the cap on how many sessions it runs at once. Above one, the sessions sit under a single memory limit, and the kernel doesn't pick its victims by session, so a heavy session can take the others down. Run each runner at `--capacity 1` under its own limit, sized to one session's memory. Kills at that limit then stay inside the container or systemd unit that reached it.

**Sessions are slow but finish.** Check the CPU limit. The kernel throttles a container there instead of killing processes. One session's suggested start is a request of 2 CPUs with a limit of 4, which allows bursts during builds.

**Commands, builds or tests fail with `Resource temporarily unavailable`.** That is the standard message for `EAGAIN`, which a call returns when the kernel refuses a new process or thread. The sessions that share a process and thread limit may have reached it, and in that case the failure can appear in any of them.